**The role of `user.message` in starting a workflow run**

The `user.message` is where a developer describes work for an agent in Claude Managed Agents (beta). With dynamic workflows enabled, that description is all it takes: the agent reads it and determines whether to start a workflow run, a background program that runs many agents, and when. No additional API call is involved. Saying in the `user.message` or the system prompt when a run is appropriate influences the decision. Permission policies cover the tools that the run's agents call and do not cover the start of the run. Amazon Bedrock lacks the `multiagent_20261001` type that dynamic workflows use.